**Q: PR Steward runs on our self-hosted environment. I switched on a Claude Tag bundle for it. Is that enough for it to use the credentials?**

Not in a self-hosted environment. A Claude Tag bundle is where you keep credentials for PR Steward, such as a login for a private package registry, and the bundle does have to be turned on for PR Steward. When PR Steward runs self-hosted, though, it can use a bundle only through a self-hosted Agent Proxy. Without one, the bundle's credentials aren't available to it. Git and GitHub also have their own limits behind a self-hosted Agent Proxy, which matter for PR Steward's pushes.